A code-review bot has a dropdown that lets engineers choose how hard Claude should work on a pull request. The developer wants the top setting to appear only when the selected model actually offers it, and so far he has been toggling it by hand.

The matching Claude Platform feature is effort, and the Claude Models API reports support for it at two depths. `capabilities.effort.supported` covers effort overall. Each level then has its own entry: `capabilities.effort.max.supported` shows whether effort `max` is available, and `low`, `medium` and `high` have matching entries. In the Anthropic Python SDK, `capabilities` may be `None`, so it is guarded first. With `client` as the SDK client:

```python
m = client.models.retrieve("claude-opus-4-8")
if caps := m.capabilities:
    show_max = caps.effort.max.supported
```

For Claude Opus 4.8, the response marks effort `max` as supported, so the bot would show the top option.